Some evals of Claude apps involve artifacts that the prebuilt hill-climbing report viewer cannot display, since kinds outside `image`, `svg`, `html`, `pdf`, `json` and `text` become download chips. Adding support takes a change to the viewer's frontend code followed by a rebuild, and that code is not among the files extracted with the claude-api skill. The rebuild is done with `frontend/scripts/build.sh`. The change itself belongs in `report/frontend/atoms.jsx`, in the component named `ArtifactView`.